Get chat messages, the Compliance API endpoint that returns a Claude Enterprise chat's content, lists files in the `files` and `generated_files` arrays of each message. For a chat that continues in a session in the cloud, those arrays leave out any file that Claude doesn't give the user. An intermediate file written by a script is an example. Files like this stay in the session, and the Compliance API has no endpoint that downloads them.